Hana leads a platform team. She has written "never run the deploy command" in her project instructions, but she wants an enforced block, a formatter that runs after tool calls, and a variable set for each session.

All three belong in Claude Code's `settings.json`, which holds permissions, hooks, environment variables and model defaults. Unlike `CLAUDE.md`, which Claude reads as guidance, these settings are enforced whether Claude follows them or not. Hana maps her needs to keys:

- `permissions` or `hooks` allow or block specific tool calls.
- `hooks` runs a script before or after tool calls.
- `env` sets environment variables for the session.

The file exists at two scopes. Hana commits `.claude/settings.json` so that the project's team shares it. A `~/.claude/settings.json` file applies across all her projects instead.